**Full field list for `data` on `session.status_idled`?**

In a Claude Managed Agents webhook of that type, which fires when the agent is awaiting input or is paused at its session budget, `data` has five fields:

- `type`, with the value `"session.status_idled"`
- `session_id`, such as `session_01XYZ...`
- `organization_id`, such as `8a3d2f1e-...`
- `workspace_id`, such as `c7b0e4d9-...`
- `id`, which is deprecated and repeats the session ID

Read the session ID from `session_id` and ignore `id`. The payload doesn't say why the session idled. For that, list the session's events and check `stop_reason` on the latest `session.status_idle` event, because the session object itself has no `stop_reason` field.